**C# SDK 12.44.0. If Anthropic has a Skills feature in beta, where do I put the beta name?**

Pass it through `Betas` on the beta namespace, `client.Beta.Skills`. Starting with C# SDK 12.44.0, that namespace no longer sends `skills-2025-10-02` on its own and returns the same shapes as `client.Skills`, but it still accepts beta names for Skills API features that are in beta.

The argument is spelled per language on the SDK releases that dropped the old header. Ruby 1.67.0, Python 1.2.0, and TypeScript 0.122.0 call it `betas` on `client.beta.skills`, Go uses `Betas` like C#, Java uses `.addBeta()`, and Rust uses `.add_beta()`. The Skills API itself is out of beta, so ordinary Skill management needs no beta name at all.